**Q: My teammate and I each got a different GitHub error while submitting a plugin to Anthropic's directory. How do we clear them?**

The developer portal at claude.ai/directory/manage shows one of two messages when it can't confirm that your GitHub account can push to the plugin's repository, and each has its own fix:

- **GitHub isn’t connected for this Claude organization**: select **Connect GitHub** in the message itself to connect your account, then try the action again.
- **The connected GitHub account can’t push to this repository**: your account is connected but lacks push access. Ask an admin of the repository to give your GitHub account write access, then try again.

You can resolve the first message yourself, while the second needs a repository admin.